**Q: Minimal example of several Claude agents running asynchronously and messaging each other?**

Read "Async multi-agent orchestration," a Claude Cookbook recipe by Paul Chen from June 2026, listed under Agent Patterns. It presents two async multi-agent patterns and reduces each to its bare messaging and lifecycle mechanics.

The first pattern is a fixed team of N agents that send peer messages to one another through a shared hub. The second uses async subagents that are spawned dynamically. Start with the hub pattern if you know the size of your team up front and want its members to talk to each other, and with the spawning pattern if you want to create subagents while the work runs.